**Q: I'm new to administering Claude for our company. A colleague told me we have to set up our own key or Anthropic won't apply any encryption. Is that right?**

Your colleague is mistaken. Anthropic provides default encryption, and customer-managed encryption keys (CMEK) are an optional alternative to it. With CMEK, your organization provisions a key in its own AWS KMS, Google Cloud KMS, or Azure Key Vault, and Anthropic uses it to encrypt certain data in Claude, such as chats, projects, and files.

Enabling it is your organization's choice, and it takes the place of the default encryption Anthropic provides. An organization that doesn't enable CMEK stays on that default. The option is open to eligible organizations on Enterprise plans and the Claude Platform.